The file pane and the git panel in Claude Desktop's Code tab were changed on 2026-08-25 to respect the administrator's setting for allowed workspace folders. The change applied to third-party (3P) deployments and shipped in v1.37937.0. The setting that both panels have followed since that version is `allowedWorkspaceFolders`.